Any host that an admin has not allowed is unreachable, since outbound traffic to it is blocked outright. For connections that an admin does add to a channel's profile, the credential is kept in independent storage, linked to the identity of that channel, and injected at the network boundary when a request is made. Anthropic describes these measures as part of the security design of agent identity in Claude Tag.